**Our router picks a backup model from business rules that change weekly. Neither built-in fallback option on the Claude API looks flexible enough for refusals. What's left?**

Write your own retry. It's the approach meant for custom logic, and you use it instead of server-side fallback (the API retries inside one request) or client-side fallback (one setting on the SDK client), both of which are in beta. Your code detects `stop_reason` equal to `refusal`, applies your rules, and sends the request to the model they select.

Two jobs come with that control. You write the retry code yourself, and you redeem fallback credit, which is how you avoid paying for a second cache write when the request goes to the other model.